Sensitivity label blocking, an Enterprise plan feature for Microsoft Purview labels, also covers the case where a label is unreadable. With blocking on, if the Claude for PowerPoint add-in cannot read a presentation's label, Claude does not work with that presentation. An unreadable label therefore has the same result as a label that the organization has blocked.